**Design note: making Contextual Embeddings affordable with prompt caching**

*Problem.* Contextual Embeddings require one Claude request per chunk, and each request includes the chunk's full source document so that Claude can describe where the chunk belongs. Without caching, the same document is paid for as fresh input again and again.

*Request shape.* The Claude Cookbook contextual retrieval guide (September 13, 2024, Python) splits a single user message into two text blocks. The stable part comes first and is marked for caching, and the part that changes per chunk follows unmarked:

```python
"content": [
    {"type": "text",
     "text": DOCUMENT_CONTEXT_PROMPT.format(doc_content=doc),  # <document>...</document>
     "cache_control": {"type": "ephemeral"}},
    {"type": "text",
     "text": CHUNK_CONTEXT_PROMPT.format(chunk_content=chunk)},
]
```

*Processing order.* Caching pays off only when requests for the same document come close together. The guide's `ContextualVectorDB` class therefore iterates over documents and, inside each, over that document's chunks. The first chunk writes the document to the cache and later chunks read it.

*Supporting features.* Automatic prompt caching is one of four key features of the class. The other three are parallel processing through `ThreadPoolExecutor` with a configurable thread count, token tracking that monitors cache performance and calculates cost savings, and persistent storage of embeddings and contextualized metadata on disk.

*Reported outcome.* On its codebase dataset of 737 chunks, the guide reported that 70-80% of input tokens came from the cache, and that an ingestion job of roughly $15 fell to roughly $3. Those figures describe that dataset at the time of publication. The price of a cache read differs by model, so savings elsewhere vary.